# Design note: authentication and provider coverage for a Go service calling Claude

**Context.** The service calls Claude through the Anthropic Go SDK (anthropic-sdk-go) on more than one provider and also runs an organization administration job. This note records which 1.x release introduced each capability the design depends on.

**Authentication.** Version 1.39.0 (2026-05-04) added three client options: Workload Identity Federation, interactive OAuth and auth profiles. One day later, version 1.40.0 (2026-05-05) made it possible to target a workspace in the OIDC federation token exchange. The design uses federation with a chosen workspace, so authentication needs 1.40.0.

**HTTP behavior.** Version 1.39.0 also introduced a default HTTP client with a timeout and support for setting headers through the environment.

**Providers.**
- Vertex: the EU region arrived in 1.35.0 (2026-04-10).
- Bedrock: the Mantle client switched to using the auth header in 1.36.0 (2026-04-14).
- Claude Platform on AWS: a dedicated AWS client was added in 1.42.0 (2026-05-11).

**Refusal handling.** Version 1.49.0 (2026-06-09) added `claude-mythos-5` and `claude-fable-5` with server-side fallbacks on refusal. Not every API provider supports server-side fallbacks, and the same release supplied a client-side fallbacks middleware for those that do not. The service uses the middleware only with such providers. Version 1.61.0 (2026-07-24) then expanded the credit token types for client-side fallback and added a default option for server-side fallbacks.

**Administration.** Support for Organization API endpoints came in 1.67.0 (2026-08-26), which also filled in missing `anthropic-beta` values and added the beta `updates` thinking display mode. The endpoints reached general availability later, in 1.77.0 (2026-09-30).

**Decision.** The floor is 1.67.0, set by the administration job. A build without that job would need only 1.61.0.